The source-management skill in Anthropic's Enterprise Search plugin has Claude track the availability of each source during a session, and report which sources were searched so the user knows the scope of the answer. Three states appear in its status display, as in these lines, where the `~~` names are placeholders for tool categories:

```
Source Status:
  ~~chat:        ✓ Available
  ~~CRM:   ✗ Not connected
  ~~knowledge base:      ⚠ Rate limited (retry in 2 min)
```